`Trusted devices now required — run /remote-control to start a new session` is resolved from the terminal where Claude Code is running. At the Claude Code prompt, start a new session of Remote Control, the feature that connects the local session to claude.ai/code or the Claude mobile app:

```text
/remote-control
```

Then open the new session from your phone or browser. Its URL differs from the old one, and the phone or browser might not show the conversation's earlier messages. If you set `DISABLE_TELEMETRY` or `DO_NOT_TRACK`, check the Remote Control requirement for those variables first.